The cloud workspace where a maintainer tunes a Claude-based changelog writer for an open-source library gets wiped when the session ends. Last time, six rounds of results disappeared with it.

An eval hill-climb, the loop of changing a Claude app and rerunning a fixed eval, keeps each round's record in a `vN/` directory. It holds `results.jsonl` for per-case results, `summary.json` for the aggregate, `traces/` for transcripts, and `change.md` and `change.patch` for the change itself. Writing those files is not enough on a machine that will vanish.

When the session or machine is ephemeral, such as a CI runner or a remote session, each round's `vN/` must also be copied to storage that survives it. The maintainer adds that copy to the recording step of every round, alongside the usual updates to `_state.json` and `narrative.md`.